A coding pipeline whose test suite gives a pass or fail verdict on every task does not have to pick one Claude effort level (the control over thinking, tool calling, and self-verification) for all its work. The cheapest approach starts everything low and escalates only what fails. The price is latency: a task that fails at first needs the wall-clock time of two runs. A weak checker is the other risk, because bad work that it approves never gets a second attempt. Claude Platform's name for this approach is re-running failures at higher effort.